Clicks in a CAD review agent land in the wrong place whenever Claude has just taken a close-up look at a small toolbar. The developer's code treats the next click position as relative to the close-up image and converts it back to the full screen.

That conversion is the bug. With the computer toolset (`computer_toolset_20260801`), the GA request shape for computer use on the Claude API, coordinates are in the pixel space of the full screenshots the application returns. This still holds after a `zoom`, the member tool that returns the close-up image. A `left_click` that follows a `zoom` refers to the full screenshot, so the close-up conversion should be removed.

The returned screenshots must also already fit the model's image limits. If the CAD workstation's capture exceeds them, the application shrinks it before sending, and Claude's coordinates then refer to that smaller full screenshot.